Claude API version `2026-10-21` on Amazon Bedrock is available only for Claude 4.7 and later models. Bedrock calls to a model numbered 4.6 or lower have to keep the API version they use today. For SDK users, that means staying on the current SDK version. For integrations that set the API version themselves, it means continuing to send the current value. Those calls can move to `2026-10-21` after they are first switched to a Claude 4.7 or later model.